Fahrenheit for San Francisco, Celsius for Tokyo, and no unit at all for New York: these three cases illustrate valid inputs for a weather tool whose schema requires nothing but `location`. A Python developer calling Claude Opus 5.6 (`claude-opus-5-6`) through the Claude Messages API attaches them to the tool's own entry in `tools`, under the key `input_examples`.

```python
client = anthropic.Anthropic()

weather_tool = {
    "name": "get_weather",
    "description": "Get the current weather in a given location",
    "input_schema": {
        "type": "object",
        "properties": {
            "location": {"type": "string"},
            "unit": {"type": "string", "enum": ["celsius", "fahrenheit"]},
        },
        "required": ["location"],
    },
    "input_examples": [
        {"location": "San Francisco, CA", "unit": "fahrenheit"},
        {"location": "Tokyo, Japan", "unit": "celsius"},
        {"location": "New York, NY"},
    ],
}

response = client.messages.create(
    model="claude-opus-5-6",
    max_tokens=1024,
    tools=[weather_tool],
    messages=[{"role": "user", "content": "What's the weather like in San Francisco?"}],
)
```